**I heard that filing the Enterprise Frontier Safeguards application is enough to start using Covered Models with no retention. True?**

No. Covered Models are the Claude models that require data retention, and until your organization holds a data retention exemption, you can use them only with retention. A pending Enterprise Frontier Safeguards (in beta) application doesn't change that. An organization with Legacy zero data retention (Legacy ZDR) can turn on 30-day retention for a workspace in the meantime; in that workspace, Anthropic retains prompts and responses. Approval won't revert the setting. It remains in effect until you change it on the Claude Console's Data retention page at https://platform.claude.com/data-controls/retention.